Two teammates on a mystery-dinner script generator each edited the deployment config in the same week, and each appended a backup model for declined scenes. After the merge, requests stop going through. The Claude API returns a 400 of this form:

```text
`fallbacks[{index}].model` '{entry}' duplicates an earlier entry in the fallback chain.
```

The list is the `fallbacks` field of server-side fallback, a beta feature (header `server-side-fallback-2026-07-01`) that has the API retry a refused request on another model. This error means that two entries in the list resolve to the same model. The `{index}` in the message marks the position of the repeat, and `{entry}` shows the name it used.

The fix is to delete either of the two entries. The teammates keep the one whose settings they want and remove the other.